**Same web search request, different model, and now a 400. The message mentions `allowed_callers`. What happened?**

The model you switched to doesn't support programmatic tool calling. On `web_search_20260209` and later, Claude's web search tool defaults `allowed_callers` to `["code_execution_20260120"]`, meaning searches are called from code execution so results can be filtered with code. Models without programmatic tool calling require `allowed_callers: ["direct"]` instead, and when it's absent the API returns a 400 error telling you to set it.

The fix goes on the tool entry, shown here for the Python SDK:

```python
tools=[{"type": "web_search_20260318", "name": "web_search", "allowed_callers": ["direct"]}]
```

With that setting, web search is called directly and dynamic filtering (the code-based filtering step) does not run.